**Can I paste the example `helm upgrade` as is?**

*Turning on sandbox file copying (preview Files API) for self-hosted Claude Managed Agents on Kubernetes. `sandbox.files.enabled` is `true`. I was handed this command, but our release isn't named `cma`:*

```bash
helm upgrade cma kubernetes/chart --namespace cma -f cma-values.yaml --wait
```

Adapt it first. Run it once per environment, from the top directory of the archive for the release you're running, substituting that environment's Helm release name, namespace and values files, and adding any `--set` options that the environment uses. This upgrades the sandbox chart, which adds the copying container. When you test the result, start a new session: sessions that already have a sandbox don't get copying. Make sure that every sandbox image was built from your release's archive beforehand, because new pods with an earlier image can't run any session.